`extraHeaders` in the Claude API PHP SDK for API version `2026-10-21` changes a request's credential through its `Authorization` entry. A value of `null` sends the request with no credential, and `"Bearer {$otherKey}"` sends another key. The `X-Api-Key` entry lost both abilities: `null` there leaves the key on the request, and a second key there goes out together with the client's. Code that removed the key for the whole client should remove `Authorization` in a middleware.

```php
// No credential
'extraHeaders' => ['Authorization' => null]

// Another key
'extraHeaders' => ['Authorization' => "Bearer {$otherKey}"]
```